**`McpSSEServerConfig` and `McpHttpServerConfig`**

`McpSSEServerConfig` and `McpHttpServerConfig` are the two URL-based MCP server configurations in the Python Agent SDK. Both `TypedDict` classes require a `type` and a `url` string, and both accept an optional `headers` dict with string keys and string values. They differ only in the `type` literal, which is `"sse"` for the first and `"http"` for the second.

```python
class McpSSEServerConfig(TypedDict):
    type: Literal["sse"]
    url: str
    headers: NotRequired[dict[str, str]]


class McpHttpServerConfig(TypedDict):
    type: Literal["http"]
    url: str
    headers: NotRequired[dict[str, str]]
```